**My security posture export from Anthropic's Compliance API shows attestations, but the person who signed off is always blank. Did I break something?**

Probably not. In the security posture response, `attested_by` inside a control's `attestation` is `null` in three situations:

1. The Compliance Access Key holds neither `read:compliance_user_data` nor `read:org_audit`.
2. The attester's account has been deleted or is being deleted.
3. The endpoint does not return who attested for that organization.

Since every entry is blank for you, start with the key's scopes: `read:compliance_org_data` alone lets you call the endpoint but does not reveal attesters. When the field is filled in, it is an object whose `type` is always `user_actor` and whose `user_id` begins with `user_`:

```json
"attested_by": {
  "type": "user_actor",
  "user_id": "user_01AbCdEfGhJkLmNpQrStUvWx"
}
```